**Q: New to vaults on the Claude API platform. What are they, do the credentials survive if I remove one, and is any of it logged?**

A vault is a workspace-scoped container that stores credentials agents use to access external tools. Credentials share the vault's fate: archiving a vault archives them with it, and permanently deleting a vault deletes them.

The Claude Compliance API's feed (`GET /v1/compliance/activities`) records eight types. For vaults:

- `platform_vault_created`
- `platform_vault_updated`
- `platform_vault_archived`
- `platform_vault_deleted`

For individual credentials:

- `platform_vault_credential_created` (added to a vault)
- `platform_vault_credential_updated`
- `platform_vault_credential_archived`
- `platform_vault_credential_deleted` (permanent)

If a credential has gone missing, check the vault-level archive and delete types as well as the credential types.